**Q: I changed a tool config in my Claude app, ran the whole eval, and got a wall of zeros. Turns out the setting was being rejected on every call. How should I have caught that?**

With a one-case probe. A tool config is a config-surface lever, like a model parameter or `effort`: something validated server-side at create or call time, as opposed to prompt content. When a hill-climbing round changes one of these, run a single case first, confirm the lever is accepted and, where the response exposes it, confirm it is echoed back.

A loud validation error on that case is the cheap outcome. You hit the expensive one: a runner that degrades the config error into retries or scored zeros and runs the full set anyway.